Every Sunday, a genealogy website bundles thousands of parish-record transcription jobs into one overnight submission to Claude. The bundle has grown to 310 MB and is now rejected. The developer is puzzled, because a 310 MB upload to Claude's file storage succeeded earlier that week.

Two different limits are at work on the first-party Claude API. The Files API, which uploads and manages files for use across multiple API calls, has the largest request size limit at 500 MB. The Message Batches API (`POST /v1/messages/batches`), which processes Messages requests asynchronously, accepts requests of up to 256 MB. Going over either limit produces a 413 `request_too_large` error. The upload fit within 500 MB, but the batch broke the 256 MB ceiling, so the Sunday work has to be divided into submissions of at most 256 MB each.